Failed transactions are tracked under Revenue & Sales in the business-pulse skill of Anthropic's Small Business plugin. The default yellow flag goes up for any failed transaction over 200. Red is triggered by any failed transaction over 1,000, or by 3 or more failures in the week. Both amounts are in the business's own currency, whatever it invoices in.